**Worked example: approving shell commands while the server judges the rest**

A team building on Claude Managed Agents wants its agent to work with files without approving every call, but wants to sign off on each shell command. The agent has no need for the web.

The built-in tools come from the `agent_toolset_20260401` entry, which requires only `type`. Its optional `default_config` covers all tools, and its optional `configs` lists per-tool exceptions. The team uses both:

```json
{
  "type": "agent_toolset_20260401",
  "default_config": {
    "enabled": true,
    "permission_policy": { "type": "auto" }
  },
  "configs": [
    { "name": "bash", "permission_policy": { "type": "always_ask" } },
    { "name": "web_fetch", "enabled": false },
    { "name": "web_search", "enabled": false }
  ]
}
```

Writing `auto` explicitly matters, since the agent toolset otherwise defaults to `always_allow`, which executes tools automatically. With this setup the server evaluates each `read`, `write`, `edit`, `glob` and `grep` call, while the `bash` entry replaces the default policy and makes shell calls wait for approval.

When the agent calls `bash`, the application takes the ID of the triggering `agent.tool_use` event, which begins with `sevt_`, and answers:

```json
{ "type": "user.tool_confirmation", "tool_use_id": "sevt_abc123", "result": "allow" }
```

A `toolu_` ID is the wrong value for `tool_use_id`. The same event type answers calls that `auto` pauses, as well as paused `agent.mcp_tool_use` and `agent.custom_tool_use` events, and multiple confirmations may share one `events` request.